**`scripts/apply_theme.js` in the `pptx` skill**

`scripts/apply_theme.js` is a Node module in the `pptx` skill of Anthropic's anthropics/skills repository that exports `applyTheme`. Called after `pres.writeFile()`, it writes the colors and the XML-escaped name of the `THEME` object into the deck's theme. It serves structured decks, meaning decks built on a theme, layouts, placeholders and sections. A command-line form takes the theme from a JSON file.

```js
const { applyTheme } = require("<this skill's directory>/scripts/apply_theme.js");
await applyTheme("deck.pptx", THEME);
```

```
node scripts/apply_theme.js deck.pptx theme.json
```